**I'm learning Rust and the Claude API at the same time. Can you walk me through one request from start to finish?**

With the Anthropic Rust SDK (beta), a request takes four steps: create a client, build the parameters, send them, and read the reply.

```rust
use anthropic::{
    Client,
    types::messages::{MessageCreateParams, MessageParam, Model},
};

#[tokio::main]
async fn main() -> anthropic::Result<()> {
    let client = Client::from_env()?;

    let params = MessageCreateParams::builder()
        .model(Model::ClaudeOpus5_6)
        .max_tokens(1024)
        .messages([MessageParam::user("Hello, Claude")])
        .build();
    let message = client.messages().create(params).await?;
    println!("{}", message.text());
    Ok(())
}
```

`Client::from_env()?` makes the client. The builder sets the model, the `max_tokens` value and one user message. `client.messages().create(params).await?` sends the request, and `message.text()` gives you the reply's text. `MessageCreateParams`, `MessageParam` and `Model` are all imported from `anthropic::types::messages`.